**Scripting Managed Agents vault calls from a shell, no SDK. Which headers do I need, and do the credential routes need them too?**

Three headers, and yes, the nested credential routes under `/v1/vaults/{vault_id}/credentials` need the same ones. Claude Managed Agents is in beta, so send the beta header, an `anthropic-version` header and your API key:

```
GET /v1/vaults
Authorization: Bearer <key>
anthropic-version: 2026-10-21
anthropic-beta: managed-agents-2026-04-01
```

The key can go in `x-api-key` or in `Authorization: Bearer <key>`; the SDK releases that send `2026-10-21` use Bearer. That version value is one example of an `anthropic-version`. If you later move to the Python or TypeScript SDK, calls under `client.beta.vaults.*` get the beta header automatically.